"Unlink" removes a bank from Personal Finance, Claude's US-only beta on Pro, Max and Ultra plans. Open your linked accounts through the three-dot menu and "Manage linked accounts" (web and Claude Desktop) or the gear icon (iOS and Android). Select "Unlink" on the bank, tapping the bank first to open it if you are on iOS or Android, then select "Unlink" a second time to confirm. Take care with the last linked bank: removing it also resets the dashboard, deleting your widgets, their settings such as budgets, and your setup answers, with no way to undo it.